**Q: Which values does `prefix_mismatch_behavior` take, and do the model-switching rules for thinking blocks only hold for one of them?**

On the Claude API it has two modes, `"error"` and `"drop_block"`. The parameter belongs to the prefix check of preserved thinking, which tests whether the conversation ahead of a replayed `thinking` block is unchanged. The rules for switching models mid-conversation were observed under both modes, using four models: `claude-opus-5`, `claude-opus-5-5`, `claude-fable-5` and `claude-fable-5-1`. As of 2026-09-03, upgrades, downgrades, round trips and a downgrade combined with an edit all returned 200 in either mode. Choosing one mode over the other therefore doesn't change whether a model switch goes through.